Kofi built his startup's gateway himself and wants teammates to choose its models from Claude Code's `/model` list, with readable names, instead of pasting IDs from a chat message.

Claude Code's gateway model discovery does this for gateways in the Anthropic Messages format once developers set `CLAUDE_CODE_ENABLE_GATEWAY_MODEL_DISCOVERY=1`. Kofi's job is to serve `/v1/models` with a response containing a `data` array. From every entry, Claude Code reads three fields: `id`, plus `display_name` and `description`, both optional.

```json
{
  "data": [
    {
      "id": "claude-sonnet-4-6",
      "display_name": "Claude Sonnet 4.6",
      "description": "Default model for everyday coding tasks"
    },
    { "id": "claude-opus-4-8" }
  ]
}
```

The second entry shows that an `id` alone is enough. Each `id` must contain `claude` or `anthropic`, in any letter case, or Claude Code ignores the entry.